A chess-coaching site runs a side-by-side trial of five Claude models, sending identical requests with only the model ID changed. The developer calls it a fair test, but a teammate suspects that a hidden setting differs between the runs.

The teammate is right. The effort parameter steers adaptive thinking, in which the model decides how much to think, and its default on the Claude API depends on the model:

| Default effort | Models |
| :-- | :-- |
| `high` | Claude Opus 4.8, Claude Fable 5.2 |
| `medium` | Claude Opus 5.6, Claude Sonnet 5.6, Claude Haiku 5.5 |

With effort left unset, the trial compares two models at `high` against three at `medium`. Choosing the same effort value for all five removes that difference. Before adding other models, the developer should check for a listed default: a model without one doesn't support the effort parameter.